An organization's own data and settings can keep a Compliance API request for local sessions, those run on users' machines, failing for an extended period. This happens while a retention or data-handling setting on at least one session in the requested range still cannot be evaluated. Since server load is not the cause, holding a walk through the pages open and waiting is the wrong response; return on a later run. The 503 has type `overloaded_error` and says "The local-sessions index cannot currently evaluate retention overrides for this page. Try again later."